**We use Claude Platform on AWS. A colleague says I must run `ant auth login` before `ant apply` for Managed Agents, and that any `ant` version is fine. True?**

Neither claim holds. On Claude Platform on AWS, you set two environment variables in place of `ant auth login`: `AWS_REGION` and `ANTHROPIC_AWS_WORKSPACE_ID`.

The version matters too. The `ant apply` setup flow for Claude Managed Agents needs the `ant` CLI 2.18.0 or later, so install or upgrade it if it is missing or older. Check with:

```sh
ant --version
```

Claude Models on Google Cloud (Anthropic managed) differs again: it calls for the latest `ant` and has its own CLI setup, which also takes the place of `ant auth login`.